**Q: Smallest possible custom session store for the Claude Agent SDK. Signatures?**

You need two asynchronous methods. `append` writes transcript entries during a query, and `load` reads them back for resume. Each takes a `SessionKey`, which addresses one transcript. In TypeScript, the required part of the `SessionStore` type is:

```typescript
append(key: SessionKey, entries: SessionStoreEntry[]): Promise<void>;
load(key: SessionKey): Promise<SessionStoreEntry[] | null>;
```

The Python protocol declares the same pair:

```python
async def append(
    self, key: SessionKey, entries: list[SessionStoreEntry]
) -> None: ...
async def load(self, key: SessionKey) -> list[SessionStoreEntry] | None: ...
```

`append` returns no value, while `load` returns the stored entries, or `null` (`None` in Python) for an unknown session. An object with these two methods is a valid store, because the listing, deletion, and subkey methods are optional.